Four token counts with four different prices make up what a Claude API task cost: output, cache reads, cache writes and regular input. A developer whose app has been saving these counts can add them across every request belonging to one completed task, apply each rate, and get a free cost-per-task baseline. The records that make this possible are the `usage` objects the application logged, and the unit of summation is the task, not the request.